**Which identifiers are needed to archive a thread on Amazon Bedrock**

To archive a thread in Claude Managed Agents on Amazon Bedrock (beta), a caller supplies two identifiers, both in the URL path: one for the session that owns the thread and one for the thread itself. The owning session goes in the string parameter `session_id`, and the target thread goes in the string parameter `thread_id`. With example IDs, an Archive Session Thread request line reads:

```
POST /anthropic/v1/sessions/sesn_011CZkZAtmR3yMPDzynEDxu7/threads/sthr_011CZkZVWa6oJjw1rgXZpnBt/archive
```